**Does your code ever rewrite a past turn?**

Anyone assembling the `messages` array by hand should answer that before adopting Claude Fable 5.2. A changed earlier message, a rebuilt `system` or `tools` value, or compaction on the client makes the later thinking blocks invalid for this model. The safe design only ever appends. To confirm that an application behaves this way, run it in a test with `claude-fable-5-2` as the model. Every problem to fix appears as an entry named `prefix_binding_mismatch`.